**Four Claude Workflows at Cyera Compared**

Anthropic's case study of the cybersecurity company Cyera says its Claude workflows share a shape: an agent takes the repetitive first pass, and a person reviews before anything ships. The four examples here differ in team, input and reported result.

| Workflow | What Claude does | Reported result |
|---|---|---|
| Ask Claude channel | A scheduled task drafts replies to employee questions for the owner's review. | Daily triage fell from five or six hours to roughly 30 minutes. |
| Legal NDA review | A Claude Cowork plugin pre-reviews inbound NDAs. | The plugin carries 20 playbooks. |
| New York event | Cowork queried Salesforce and built a 3,500-person list. | Registrations went from 105 to more than 400 overnight. |
| Asana tickets | Each marketing team member has an Asana agent. | The review lead saved maybe 12 hours a week, according to Joe Tustin. |

The Ask Claude task runs on a clock. About every 30 minutes it checks the internal channel and reads new messages against Cyera's knowledge bases and past answers. The legal plugin works on incoming non-disclosure agreements, with a lawyer reviewing what it drafts.

Marketing supplies both a single campaign and a standing process. The team runs more than 1,000 events a year, and for one in New York it used Cowork to pull every tri-state opportunity and contact and to reach out to every salesperson and their manager. The Asana agents address tickets that used to be reviewed in a weekly meeting of an hour or more. Gatekeeper agents now catch missing pieces, such as a Figma file or URL, before submission, and the review lead's agent polls the rest. Tustin is Cyera's Principal Technologist for Applied AI.